Managing social content, customer conversations, bookings and sales is a job that one component of the AI Social Hub by MakeBox plugin for Claude assists with. Two conditions apply: the person must be an authorized AI Social Hub & CRM user, and the assistance reaches as far as the connector exposes those tools. The component that does this is called social-workflow.